Keeping costs and rate limits under control on the Claude API is easier when the token count of a message is known in advance. A developer about to send Claude a long document can get that figure first with a request to this address:

```
POST https://api.anthropic.com/v1/messages/count_tokens
```

The pre-send check for how many tokens a message contains is provided by the Token Counting API.